Getting to on-brand sales emails, proposals and LinkedIn posts in Claude Cowork ends with `/brand-voice:enforce-voice`, but a few steps come first. That command relies on durable guidelines, which `/brand-voice:generate-guidelines` builds from the discovery report of `/brand-voice:discover-brand`. Discovery in turn comes after installing the plugin, opening Cowork and connecting one or more platforms, preferably Notion. Pointing Claude at particular documents is an alternative route. This sequence is the quick start in the README of Tribe AI's Brand Voice plugin.